**Q: Since my client already knows the task ID, why not start calling `tasks/get` the moment the request is sent?**

SEP-1686, the Model Context Protocol tasks proposal created 2025-10-20, recommends against making that your default. Even though the client generates the task ID, the standard approach is to wait for the server's `notifications/tasks/created` notification, which signals that the task is ready, and only then begin polling.

Proactive polling without the notification is a fallback for constrained environments only, such as sHTTP where the client or server lacks SSE stream support. It can also waste calls when the server doesn't support tasks. SEP-1686 is a historical record of the experimental tasks feature in the `2025-11-25` specification, and protocol changes made after finalization are not reflected in it.